# Practice Exercises: Tools and Session Calls in Claude Managed Agents

Try each exercise for the Managed Agents beta in the TypeScript SDK, then compare with the solution. An agent is a reusable configuration, and a session is one run of it.

**Exercise 1.** An agent on `"claude-opus-5-6"` declares an MCP server (an external tool server) named `"my-tools"` in `mcp_servers`. What gives the agent that server's tools?

*Solution.* An entry in the agent's `tools` array: `{ type: "mcp_toolset", mcp_server_name: "my-tools" }`. The `mcp_server_name` value has to match the `name` in the declaration.

**Exercise 2.** The same agent also needs the built-in tools, without web access. Write the array.

*Solution.* Both toolsets sit side by side:

```typescript
tools: [
  {
    type: "agent_toolset_20260401",
    default_config: { enabled: true, permission_policy: { type: "auto" } },
    configs: [
      { name: "web_fetch", enabled: false },
      { name: "web_search", enabled: false },
    ],
  },
  { type: "mcp_toolset", mcp_server_name: "my-tools" },
],
```

The `auto` policy lets a call pause for your approval. An unattended run should answer `deny`, and no run should answer `allow` to every paused call.

**Exercise 3.** A dashboard must show the status and usage of session `"sesn_011CZxAbc123Def456"`.

*Solution.* Call `client.beta.sessions.retrieve("sesn_011CZxAbc123Def456")`, which returns the session's details, and display `session.status` and `session.usage`.

**Exercise 4.** Name the methods for enumerating sessions, archiving one and deleting one.

*Solution.* Use `client.beta.sessions.list()` to enumerate, `client.beta.sessions.archive(sessionId)` to archive and `client.beta.sessions.delete(sessionId)` to delete.